**Q: With the `sentry/` Managed Agents quickstart, my reading is that the agent's sandbox never gets my Sentry token. True?**

True. A browser OAuth grant lands in a vault as a refreshable `mcp_oauth` credential. Anthropic injects it on the MCP connection and refreshes it, so the sandbox never holds a token. Setup runs inside Claude Code with Sentry's Agent Plugin.

The app itself, from Anthropic's claude-quickstarts repository, is a Sentry triage agent on Claude Managed Agents with no host process. A deployment starts a session on a cron expression. The agent pulls the last 24 hours of issues through Sentry's hosted MCP server, asks Seer for root-cause analysis where it is available, and writes a report ranked by user impact.